**Q: A colleague swears she never turned on a certain skill, yet it was active on her Claude account. Can I tell from the activity log whether she did it or it happened by itself?**

Yes, the Compliance API feed (`GET /v1/compliance/activities`) uses different activity types for the two cases. `claude_skill_auto_enabled` means the skill was turned on for the member automatically, and its `trigger` field gives the cause, such as another member sharing an eligible skill with her. If a skill enabled that way is later turned off automatically, the feed records `claude_skill_auto_disabled`, whose `reason` field says why.

A user's own toggles are `claude_skill_enabled` and `claude_skill_disabled`. For a skill that works as a plugin, those manual toggles appear as `claude_plugin_enabled` and `claude_plugin_disabled` instead.